**My runner VM image is built. What do I actually run when each new VM boots?**

Three commands, all as root in the same first-boot step, finish a Claude Code self-hosted runner that uses the self-hosted Agent Proxy (public beta) in the Debian or Ubuntu example:

```bash
echo '<proxy-ip> <proxy-host>' >> /etc/hosts
<secret-command> | install -D -m 600 -o claude -g claude /dev/stdin /etc/claude/environment-secret
systemctl start claude-runner
```

The first line adds the hosts entry for the proxy. The second pipes the secret that the runner starts with from your secret manager into a file owned by `claude` with mode `600`; substitute your own command for `<secret-command>`. The third starts the unit. Run it after the secret is placed, and only once, because a second start fails.